**Q: Org owner here. Anything I need to switch on before I can roll out skills to my Claude organization?**

Two toggles. On a Team or Enterprise plan, open Organization settings > Plugins & skills in Claude, select the "Policy" tab, and confirm that both of these are on:

- **Cloud code execution and file creation**
- **Skills**

The first one is easy to overlook, but skills depend on code execution to work. If code execution is disabled for your organization, skills will not be available at all. Check both settings first, and then provision your skills from the same Plugins & skills page.